**Shift handoff note: dependency agent paused overnight (self-hosted Claude Managed Agents, sample)**

To the morning operator:

I paused `agent_local_011CYm1BLqPXpQRk5khsSXrs` on our self-hosted Claude Managed Agents server. The response to the pause request carried this `status` object:

```json
{
  "type": "pausing",
  "paused_reason": {
    "type": "manual",
    "paused_by": { "type": "api_actor", "api_key_id": "server" },
    "paused_at": "2026-11-30T19:47:31.371070Z"
  }
}
```

`pausing` is the first of two values. The second is `paused`, which usually arrives within 30 seconds, and the agent has it now. The `paused_reason` object records the reason type, who set the pause, and the time.

**Who can lift it.** As `paused_by` shows, I used the server API key. That key counts as an administrator, and we run the built-in roles, so only an administrator can lift this pause. The agent's creator isn't an administrator and can't.

**What the console shows.** The agent is labeled **Paused**, while its sessions read **Idle**. The console can display sessions that way under both **Pausing…** and **Paused**, so the session labels don't mean the pause failed.

**What application teams may report.** New sessions, messages, and tool confirmations fail with HTTP `400` and an `error.details.error_code` of `agent_paused`. Tool results still go through, unless the same request also carries an interrupt.

**Still open.** I haven't finished checking containers and pods. `paused` reflects only the server's records of this agent's own sessions. Please look for sandboxes whose worker lost contact with the server, whose session is terminated, archived, or deleted, or whose work item was force-stopped. Code in a sandbox can force-stop a work item, so that last case deserves attention. Stop any sandbox you suspect, because the pause can't stop a compromised one.